**Who issued the ID? Location answers it in the Claude Tag API**

Before sending an identifier for a Slack channel or workspace to the beta Claude Tag API (Claude Enterprise organizations only), check where it will travel. A value bound for the query string has to be Slack's own ID. A value bound for the request body has to be the API-issued `id`, unless it is nested under `slack`, the only place in a body or response for Slack's own IDs. The catch is that both locations share the same two names: `slack_channel_id` and `slack_workspace_id`.